On a workstation with no network connection, a records technician finds that PDFs with selectable text are read fine while scanned agreements fail, and nothing obvious explains it. The cause is that OCR in the Contract Reasoning skill of Anthropic's Claude for Healthcare plugin is not offline. The first OCR run downloads a tesseract language file, `eng.traineddata` (about 15 MB), and caches it. On macOS the cache is `~/Library/Application Support/tesseract-rs/tessdata/`. An airgapped host can't fetch the file, so the technician has to pre-stage `eng.traineddata` and set `TESSDATA_PREFIX`; otherwise extraction of scans fails with no obvious cause. The text PDFs worked because text-layer extraction (`lit parse --no-ocr`, a command of the liteparse extractor) needs no network.